`claude-fable-5-2`, the Claude API ID for Claude Fable 5.2, has two groups of request settings that can produce a 400 error. The first is forced tool use, meaning a `tool_choice` whose type is `any` or `tool`. The second is the sampling parameters `temperature`, `top_p` and `top_k`, where certain values are rejected. Anthropic advises leaving all three sampling parameters out of the request, and the Sampling parameters documentation lists the values that fail.